# Vault credentials in the Anthropic Go SDK

The Anthropic Go SDK (anthropic-sdk-go) treats a credential as a resource that belongs to a vault. The beta service for credentials is `client.Beta.Vaults.Credentials`, and every endpoint behind it sits under `/v1/vaults/{vault_id}/credentials`. Seven methods make up the service: `New`, `Get`, `Update`, `List`, `Delete`, `Archive` and `MCPOAuthValidate`.

Two of these methods work on a vault's collection of credentials. `New` adds a credential by sending POST /v1/vaults/{vault_id}/credentials, and its result is an `*anthropic.BetaManagedAgentsCredential`. `List` sends GET to that same path and yields a `*pagination.PageCursor[anthropic.BetaManagedAgentsCredential]`. Both take the `vaultID` string directly after the context, followed by their own params struct:

```go
// newParams is an anthropic.BetaVaultCredentialNewParams
cred, err := client.Beta.Vaults.Credentials.New(ctx, vaultID, newParams)

// listParams is an anthropic.BetaVaultCredentialListParams
page, err := client.Beta.Vaults.Credentials.List(ctx, vaultID, listParams)
```

The remaining five methods work on one credential, and their signatures differ. `Get`, `Update`, `Delete`, `Archive` and `MCPOAuthValidate` each accept a single string, the `credentialID`, and then a params struct such as `anthropic.BetaVaultCredentialGetParams`. Their URLs still include `{vault_id}`, but the vault ID is not one of their positional arguments.

Reading and changing a credential share one path, /v1/vaults/{vault_id}/credentials/{credential_id}. `Get` requests it with GET, and `Update` requests it with POST. Either call hands back `*anthropic.BetaManagedAgentsCredential`, the same type that `New` produces:

```go
// getParams is an anthropic.BetaVaultCredentialGetParams
cred, err = client.Beta.Vaults.Credentials.Get(ctx, credentialID, getParams)

// updateParams is an anthropic.BetaVaultCredentialUpdateParams
cred, err = client.Beta.Vaults.Credentials.Update(ctx, credentialID, updateParams)
```